Two co-founders disagree over whether one AI coding agent is enough for their product rebuild. One thinks adding agents only adds confusion; the other wants a side-by-side list of trade-offs.

Anthropic's 2026 Agentic Coding Trends Report offers that comparison. It says a single-agent workflow processes tasks sequentially through one context window, the span of text the agent can hold at once. The report attributes to it sequential bottlenecks, a single perspective with blind spots, scope limited by the context window, general-purpose reasoning, and tasks lasting minutes to hours. Multi-agent teams get the opposite column: parallel processing, diverse views that catch issues, distributed context capacity, role-specific specialties, and projects that run days to weeks. A rebuild expected to take weeks falls on the multi-agent side of the report's table.